**Q: Am I right that a federated Claude Code Action job has to have `id-token: write` in its permissions block?**

Yes. Under Workload Identity Federation, Claude Code Action exchanges a GitHub OIDC token for a short-lived Anthropic access token, and the workflow must grant `id-token: write` so the action can fetch that OIDC token. The default GitHub App authentication path already requires the same permission.

The example job in the action's setup guide grants three other permissions alongside it, `contents: write`, `pull-requests: write` and `issues: write`:

```yaml
permissions:
  contents: write
  pull-requests: write
  issues: write
  id-token: write # required: used to fetch the GitHub OIDC token
```